Max output on Claude Opus 4.6 has two values, and the API in use decides which one applies. On the synchronous Messages API the limit is 128K tokens. On the Message Batches API the limit can reach 300K tokens. The larger figure is a beta capability, and it takes effect only with the `output-300k-2026-03-24` beta header.